**Q: I'm thinking about stepping up to lead an MCP working group. What are the qualifications, and how much time does it take?**

Every Model Context Protocol (MCP) group has one or more Leads, and interest groups call them Facilitators. To serve in either role you need at least Member status in the project and a record of sustained engagement with the group's scope. You also need to be able to facilitate across organizations and to represent several perspectives fairly. Finally, you must commit to running the group's operations. For a working group Lead, that commitment comes to 2 to 3 hours a week. The group and its leadership also need sponsorship from at least two Core Maintainers or one Lead Maintainer.